**Q: Our company publishes its own Claude Code plugin marketplace. Does that count as "official" for us?**

No, it's third-party. A marketplace is the catalog Claude Code fetches plugins from, and its name places it in one of three tiers: official, community, or third-party. Claude Code accepts the official and community names for marketplaces sourced from `github.com/anthropics/` repositories. Every other marketplace falls in the third-party tier, and that includes one published by your organization or by a coworker. The tier doesn't tell you what a given plugin does, so review plugins before installing in all three tiers. To check where a marketplace was added from, run this in your shell:

```
claude plugin marketplace list
```